Browsing skills on Claude Platform on AWS starts at `GET /v1/skills`, which the IAM action `ListSkills` authorizes. Going deeper uses a different permission: opening a skill (`GET /v1/skills/{id}`), seeing its versions (`GET /v1/skills/{id}/versions`), reading one version (`GET /v1/skills/{id}/versions/{version}`) and downloading that version's content (`GET /v1/skills/{id}/versions/{version}/content`) all share one action. Read-only access therefore extends to skill bytes, since that one action is `GetSkill`.